**`claude-opus-5-6` and `claude-sonnet-5-6` in the Anthropic PHP SDK**

`claude-opus-5-6` and `claude-sonnet-5-6` are Claude model identifiers that the Anthropic PHP SDK added in version 1.24.0, released on 2026-12-21. Two other items came in the same API change. One was `schema_enforcement_failed`, a new stop reason, that is, a value that says why a response stopped. The other was thinking titles, which were added as a beta feature.